# Worked example: two study modes, two tool sets

Consider a homework app with a research mode that looks things up and a math mode that runs calculations. It is written in Swift with Claude for Foundation Models, the beta package that plugs Claude into Apple's Foundation Models framework on the OS 27 betas.

Both modes rely on server tools. This term covers web search, web fetch and code execution, which Anthropic runs on its own infrastructure inside a single round trip. The framework has nothing to call on the device for them.

The session class belongs to Apple, so server tools are attached to the model through `serverTools:`. Each mode therefore gets its own `ClaudeLanguageModel`, here using Claude Sonnet 5, with `auth` holding the app's chosen credential:

```swift
let researchModel = ClaudeLanguageModel(
  name: .sonnet5,
  auth: auth,
  serverTools: [.webSearch(maxUses: 5)]
)

let mathModel = ClaudeLanguageModel(
  name: .sonnet5,
  auth: auth,
  serverTools: [.codeExecution]
)
```

A research conversation passes `researchModel` as its session's `model:` argument, and a math conversation passes `mathModel`.

Research mode can be narrowed further. Besides the optional `maxUses`, `.webSearch` takes an optional `domains` filter in one of two forms: `.allowing([...])` or `.blocking([...])`. The `.webFetch` tool accepts the same two options.

Students also get a panel titled "What was looked up". It reads `session.transcript.claudeServerToolActivities`, a list with one `ClaudeServerToolActivity` for every server tool call in the conversation. The `content` of an activity describes the call. For a web search that means the `query`, plus the search results after they arrive.

```swift
for activity in session.transcript.claudeServerToolActivities {
  if case .webSearch(let search) = activity.content { print(search.query) }
}
```